**Procurement checklist item: could an existing agreement with Anthropic make us ineligible for Enterprise Frontier Safeguards on Google Cloud?**

Yes, check for a Business Associate Agreement (BAA). When your company has a BAA with Anthropic, Enterprise Frontier Safeguards (EFS, in beta) is not currently available to your organization on Google Cloud's Agent Platform.

Note who the other party is, because a BAA with your cloud provider is a different case. That agreement comes up in a separate rule: traffic containing protected health information (PHI) must not use EFS, even with a cloud provider BAA in place. The unavailability for the organization is tied to a BAA with Anthropic.